Tenant analytics figures in Claude for Government, shown on the beta **Analytics** page of the tenant admin portal, include today's usage. They run one to two hours behind, and they can still rise later. Because a figure for a given period can go up after it was first read, tenant administrators should keep the files that they report from.